A travel agency's engineer, Farida, runs an assistant on Amazon Bedrock that keeps notes in a memory store. One old entry in a note's history captured a long, garbled paste, and she wants that single historical entry blanked out without hunting for some way to rewrite the history by hand.

The Claude API on Amazon Bedrock has a beta endpoint for this, called Redact a Memory Version. A memory version is one entry in a memory's history, recording a single change and who made it. The endpoint acts on one version inside one memory store:

```
POST /anthropic/v1/memory_stores/{memory_store_id}/memory_versions/{memory_version_id}/redact
```

Farida puts the store's ID and the ID of the unwanted version into the path and sends the POST. Afterwards, retrieving that version still succeeds, but `content`, `path`, `content_size_bytes`, and `content_sha256` come back as `null`.